After a day-long planning chat, the summary produced by Mei's event-planning assistant has grown so long that it barely saves space. She tried asking for something shorter, but never said which details could go.

The Claude Cookbook's "Session memory compaction" recipe (Claude API, Python, `claude-sonnet-4-6`) sets both a cap and an order of priority. Its session memory prompt, which asks Claude to compress a conversation into a sectioned summary, ends its `<compression-rules>` with these lines:

```
- Keep each section under 500 words; condense older content to make room for recent
- If you must cut details, preserve: user corrections > errors > active work > completed work
```

The 500-word limit applies to each section, not to the whole summary. When cuts are unavoidable, a client's "actually, no outdoor venue" ranks highest, errors come second, work in progress third, and finished bookings last of those four.